A freight-quoting agent looks up port conditions online and also calls the company's own rate calculator. Its developer sends the calculator's output back in a new request and expects a fresh search allowance, yet the limit is reached almost at once.

The `max_uses` limit on Claude's web search tool applies to a turn, and in the Messages API a turn can span several requests. A request continues the turn when it resumes after `pause_turn` or when its last message contains only `tool_result` blocks, as the calculator reply does. Searches from earlier requests in that turn count against the limit.

One exception covers earlier searches that Claude ran from code execution through dynamic filtering, the code-based result filtering on `web_search_20260209` and later: those are not carried over. Turns resumed with a resumption token (Resumable Messages, in beta) differ too, with the limit applying per request.